**Setting up a fresh laptop to audit our hosted Claude agent. What do I install or gather first?**

You need two tools ready and one ID at hand. The audit command is `/claude-api managed-agents-secure`, part of the `claude-api` skill bundled with Claude Code, and it checks an agent on Claude Managed Agents (beta). First, set up the `ant` CLI for the workspace that holds the agent, because the skill reads the agent through that CLI. Second, make sure Claude Code is current:

```bash
claude update
```

Then find the agent's ID. You can add it right after the subcommand, or leave it out and give it when the skill asks. The check compares settings with the guide "Secure your Managed Agents deployment" and changes nothing.